When a metric suddenly jumps or falls, when results have to be checked against targets, when raw figures need to become a scorecard with recommended actions, or when a regular weekly, monthly or quarterly review is due, Anthropic's Product Management plugin has a skill intended for the work. That skill, found in the GitHub repository anthropics/knowledge-work-plugins, is named metrics-review.